Adding a real connector later should be a swap, not a redesign, and the first version of an agent (v0) should already act as though the connector were present. To get that result when a service such as Slack or email can't be connected yet, Claude is told to build a visible mock, neither cutting the capability nor passing it off as real. This rule comes from launch-your-agent, Anthropic's Claude Code skill for building on Claude Managed Agents, which labels it "design now, wire later".